A new office coordinator has Anthropic's Operations plugin installed and wonders which words in a request are meant to bring in its help with audits. He does not want to guess.

The plugin's compliance-tracking skill answers this in the `description` field at the top of its file:

```
description: Track compliance requirements and audit readiness. Trigger with "compliance", "audit prep", "SOC 2", "ISO 27001", "GDPR", "regulatory requirement", or when the user needs help tracking, preparing for, or documenting compliance activities.
```

Six phrases are named: "compliance", "audit prep", "SOC 2", "ISO 27001", "GDPR" and "regulatory requirement". The description adds a broader condition, so the skill is also intended for a user who needs help tracking, preparing for or documenting compliance activities. A request such as "help me start audit prep" uses one of the listed phrases directly.